Tomasz maintains the billing code for a small gym chain. Last month a test passed from the moment it was written, and only later did he learn it had never checked the new discount logic at all. He wants his work with Claude Code to follow an order in which a test proves it can catch a missing feature.

The Superpowers plugin for Claude Code enforces that order. It uses "red-green-refactor" cycles from test-driven development (TDD). Under its rule, tests must fail before the implementation is written. Red is that failing stage, green is the stage where the new code makes the test pass, and refactor is the cleanup afterward. For Tomasz's next discount rule, the test is written and seen failing first, and the code that satisfies it follows.